During month-end close, several accountants at Rashid's company keep running out of Claude, and as the administrator he is asked to "just make it unlimited." How to increase usage depends on the plan. On paid Claude plans, including Pro, Max, Ultra, Team and seat-based Enterprise, the route is purchasing usage credits. The Claude Help Center covers this in two articles, "Manage usage credits for paid Claude plans" and "Manage usage credits for Team and seat-based Enterprise plans." If the organization has a usage-based Enterprise plan instead, usage is based on consumption, and the article to read is "How am I billed for my Enterprise plan?" Rashid's first step is therefore to confirm which plan his company has, and for Enterprise, whether it is seat-based or usage-based.